Giulia runs a small architecture practice in Bologna, and much of her week goes into the paperwork that surrounds a building job. She wants an assistant that knows how Italian construction documents are made, and she wants the results to look like her own office produced them.

The Claude marketplace on claude.com lists a plugin for this work, called Plintify. Its listing describes it as "Il mestiere della documentazione edile italiana per Claude", the craft of Italian construction documentation for Claude. The same description ends with "con la veste dei documenti di chi li emette", which means that the documents take the style and format of whoever issues them. For Giulia, the issuer is her practice. She can get Plintify from its marketplace page, where the button reads "Add to Claude".